**External sharing is off for our Claude Enterprise org. I assumed that means no artifact can ever get a public link unless I enable it for everyone. True?**

No. On Claude Team and Enterprise plans, an Owner can make an exception for one artifact while External sharing, the organization-wide link-sharing setting, remains off:

1. Go to Organization settings > Artifacts.
2. Find the artifact under Published artifacts.
3. Open its menu and select "Allow external sharing."
4. Confirm by selecting "Allow external sharing" again.

If you can't find the artifact in the list, check how it's shared. It appears under Published artifacts only once it is already shared with your organization or with invited people.